A backend developer maintains the service behind an order-lookup tool that his team defined for an agent on Amazon Bedrock. He wants to compare the parameters the agent's tool declares against what his service expects, and he assumes Terraform will hand him each parameter as a nested attribute.

That assumption does not match the `anthropic_beta_bedrock_agent` data source, which belongs to the Anthropic Terraform provider (public beta) and reads a Managed Agents agent. The parameters are found at this path:

```
tools.custom.input_schema
```

This attribute holds the JSON Schema for the custom tool's input parameters, and its type is String. The whole schema arrives as one string value, unlike its sibling `permission_policy`, which has nested attributes. It is read-only. To find the right tool among several, he can check `tools.custom.name`, which is also a String.